Large language models (LLMs) are AI language models with many parameters, trained on vast amounts of text data. They can generate human-like text, answer questions, summarize information, and perform a variety of other useful tasks. Claude, the AI assistant built by Anthropic, is based on an LLM that has been fine-tuned and trained using RLHF (reinforcement learning from human feedback).